**Question:** My repo sits on our team's build box and it's huge. Do I really have to clone it onto my laptop before Claude Desktop can work on it?

**Answer:** No. Claude Desktop offers SSH remote sessions: Code sessions whose Claude Code engine runs on another machine that you reach over SSH. On that host, the engine edits files, runs commands, and sends model requests to your inference endpoint. The session's interface stays in Claude Desktop on your laptop. Code that lives on a development server, a build box, or a cloud workstation can stay where it is, with nothing copied to your device. In Claude Desktop on third-party (3P), the feature requires version 1.40609.0 or later and is off until hosts are allowed.